An interaction designer reviewing an agent-built project tracker opens it on her phone and wonders how much the small-screen layout should count against it. The Canopy build plan, in Anthropic's archived riv2025-long-horizon-coding-agent-demo repository from AWS re:Invent 2025, answers this in its user-experience success criteria. Mobile and tablet layouts must be responsive, but the plan marks them "functional, not primary target". The numeric demands concern speed: the first page load must take under 2 seconds and be instant afterward, and switching views must take under 200ms. Keyboard-only use must be fully supported. Empty states, the screens shown before any content exists, must guide users to their next action, and error messages must be helpful and actionable. She checks that the phone layout functions and then times the view switches.